**Taking an MCP server's tools out of a live Agent SDK session**

Suppose a TypeScript Agent SDK session should stop using one MCP server. Disabling that server cuts its connection and drops its tools from the session, subject to version requirements. Claude Code v2.1.286 or later is needed for in-process servers built with `createSdkMcpServer()`, no matter whether they arrived through `mcpServers` or `setMcpServers()`. Claude Code v2.1.285 or later is needed to drop the tools of stdio, SSE, or HTTP servers that `setMcpServers()` added mid-session. The method on the `Query` object that disables the server is `toggleMcpServer()`.